**Joining the MCP Security Interest Group**

The Model Context Protocol (MCP) Security Interest Group is open to anyone. To take part, join the `#security-ig` channel on the MCP Contributors Discord. Discussion there runs asynchronously between calls, and the agenda for each monthly call is assembled in the same channel. The group is looking for contributors who will engage with proposals and help drive work forward rather than observe.